**Questions and answers: Grasshopper Bank in the Claude marketplace**

*What is listed under the name Grasshopper Bank?*

It is a connector on claude.com's Claude marketplace, presented with the line "Query and analyze your financial data" and an "Add to Claude" link. The connector is an MCP server, meaning the piece that links Claude to the user's banking data. Account information, transactions and other insights become available through it with AI-powered access.

*How many tools does the connector provide, and what are they called?*

There are six tools, which are the named operations the connector makes available. Every name ends in the suffix `_list`:

```
accounts_list
documents_list
external_accounts_list
products_list
scheduled_transfers_list
transactions_list
```

*Are accounts covered by a single tool?*

Two of the six names refer to accounts: `accounts_list` and `external_accounts_list`. The remaining four names refer to documents, products, scheduled transfers and transactions.

*What benefits does the marketplace entry claim?*

Three are stated, and they are the listing's own claims. It says the Grasshopper Bank connector accelerates routine analysis, that it supports financial decisions, and that it gives deeper visibility into banking operations. The wording on claude.com is: "Accelerate routine analysis, support financial decisions, and unlock deeper visibility into your banking operations."